The first-party Claude API is the baseline for what Claude Models on Google Cloud (Anthropic managed) supports. A feature such as PDF input, citations or token counting has the same status on both. A short list of features departs from that baseline and needs its own check on the Anthropic-managed platform. Among them are fast mode, MCP tunnels, computer use tool versions, self-hosted sandboxes and user profiles, each of which is missing, narrower or set up differently there.